`terraform init -upgrade` is the command that moves a configuration off its recorded release of the Anthropic Terraform provider. Plain `terraform init` picks the newest provider release and writes that choice to `.terraform.lock.hcl`. Once that lock file is committed to version control, every machine that initializes the configuration uses the recorded release. The release stays the same until someone runs the upgrade form of the command:

```bash
terraform init -upgrade
```